For a wine-pairing app on Claude Opus 5.5, a developer writes sample dialogues by hand and places them ahead of the real chat. One sample includes "Suggest a budget bottle too," copied from live code along with `clear_at: "next_user_message"`.

The model never receives that line. A turn-scoped system message (Messages API beta, header `mid-conversation-system-clear-at-2026-08-21`) renders only while no user message comes after it, and this one already has an assistant turn and a user message behind it. Transcripts imported from another system behave the same way.

If the model should read the line, leave `clear_at` unset and it renders on every request. Otherwise leave the message out.

That choice exists only for history written by the developer. When resending a conversation with the thinking blocks Claude returned, keep every message exactly as it was, `clear_at` included; on models with preserved thinking, edits can bring a 400 error.